**Tool functions in Claude applications**

Tool functions are Python functions that Claude can call when it needs additional data to help a user. They come up often in AI applications built with Claude, including Python applications that use Claude on Google Cloud's Vertex AI. A tool function can give Claude access to real-time information, such as the current date and time. It can also give Claude the ability to perform an action, such as setting a reminder.